"On your first run, bring nothing of your own." That instruction points new users to a set of public data instead. Four Protein Data Bank entries are included, showing one domain by itself and bound to three partners: PD-1, an engineered high-affinity PD-1 and a therapeutic antibody fragment. A small reference panel of public sequences comes with them. The domain is residues 18–132 of UniProt Q9NZQ7, the IgV domain of human PD-L1, which serves as the sample target for Anthropic's Binder Gauntlet miniprotein design skill.